# The life cycle of a deferred tool definition in Claude's tool search

A deferred tool is one marked `defer_loading: true` in a Messages API request, which keeps its definition out of Claude's context until the tool search tool finds it. Consider one such tool, `slack_post_message`.

**Naming.** Its author gives it a clear, descriptive name with the `slack_` prefix that its sibling tools share. Consistent namespacing by service or resource lets a single search match the whole family.

**Placement.** The tool is used only occasionally, so it is deferred, while the app's 3–5 most frequently used tools are not. It cannot hold the prompt caching breakpoint: `cache_control` on a deferred tool draws a 400, so the breakpoint sits on one of the non-deferred tools.

**Submission.** The full definition travels in the `tools` array of every request, as one of at most 10,000 deferred tools.

**Search.** Anthropic runs the search server-side, scanning the request's definitions in memory for that call. `slack_post_message` competes for one of up to 5 result slots, unless Claude sets `limit` in its search input to another integer from 1 to 10,000.

**Loading.** A match comes back as a `tool_reference`, which the API expands into the definition. Once in context, that definition counts as input tokens like any other. The search is not metered as a separate server tool, and `usage.server_tool_use` has no field for it.

**After the response.** The tool search tool stores nothing. For `/v1/messages` with the `tool_search` tool, zero data retention is eligible, subject to restrictions on Covered Models, and HIPAA is not eligible. On the next turn the application sends the definition again in the same `tools` array.